**Our plugin marketplace failed to load. Where do I see why, and does everyone have to quit and reopen the app once it's fixed?**

No restart is needed. When a plugin marketplace (the `marketplace.json` catalog your organization hosts) doesn't load in Claude Desktop on 3P, the app puts the reason in a banner on the **Plugins** page, so start there.

Fix the cause on the device, for example by correcting a git setting or completing a git sign-in. Then click **Retry** in that same banner. The marketplace's plugins appear on the **Plugins** page while Claude Desktop keeps running.